Recognizing a personal AI by its voice has a big psychological impact, and for that reason the personal AIs that people will need should have recognizable voices. This argument comes from Alan Cowen, quoted in an Anthropic case study. It reflects the position of the company he founded, Hume AI, which regards personalization as key to building trust.